**Q: At a company like Money Forward, I'd guess management simply mandated Claude Code and the engineers went along with it. Was that how it spread?**

It went the other way. Anthropic's case study describes Claude Code adoption at Money Forward, one of Japan's largest cloud-based financial software companies, as bottom-up instead of top-down. Claude Code began as a small trial with a public channel, and the trial was visible across the company, so any employee could follow along. When trial members shared their results, more than 200 engineers from teams outside the trial requested access. The case study says engineers pulled Claude Code into their workflows because they saw their peers getting real productivity gains.